ID prefixes show which resource each field points to in a sample Claude federation rule for an AWS IAM role: `fdis_` for the federation issuer, `svac_` for the service account, and `wrkspc_` for the workspace. Leaving out `name` and `match`, the sample rule for Workload Identity Federation contains:

```json
{
  "issuer_id": "fdis_...",
  "target": { "type": "service_account", "service_account_id": "svac_..." },
  "workspace_id": "wrkspc_...",
  "oauth_scope": "workspace:developer",
  "token_lifetime_seconds": 600
}
```

The scope and the 600-second lifetime are set by `oauth_scope` and `token_lifetime_seconds`.